**From script injection to teardown in a Zoom Virtual Agent page**

Six steps carry a web page from loading Zoom Virtual Agent to cleaning up after it. The page first injects the script with an API key and env, then waits for readiness. Event listeners are registered next, and control calls follow. Refreshing user variables comes fifth and can be skipped, while the final step removes the listeners at page teardown. This sequence is the web lifecycle given in the virtual-agent skill of the Zoom plugin, a partner-built Claude plugin in the anthropics/knowledge-work-plugins repository.